**Q: After we moved our HTTP MCP server to `2026-07-28` only, some older clients get `400 Bad Request` and others die before they even send a handshake. Why two different failures?**

Both groups are legacy clients, built for Model Context Protocol revision `2025-11-25` or earlier with its `initialize` handshake, and neither works with a modern-only server. The first group's requests are missing the required headers, so server validation rejects them with `400 Bad Request`. The second symptom matches clients on the deprecated HTTP+SSE transport, which fail at their opening `GET` instead. Legacy clients have no fall-forward mechanism. To keep serving them, the server may implement both behaviors, which makes it dual-era.